**`group_type` and `name`: two deprecated fields in the Anthropic C# SDK**

`group_type` on rate limits was deprecated in version 12.49.0 (2026-09-18) of the Anthropic C# SDK, which added `group` with a `display_name` to rate limits. `name` on RBAC (role-based access control) roles was deprecated in version 12.54.0 (2026-10-07), which added `display_name` to those roles.